**I've put every missing Purview label result from Inference hooks into one "label error" bucket. Is there a reason to split it?**

There is, because the two failure values of `sensitivity_labels.type` have different causes. They appear in file frames, the requests your AI security server receives for uploads under file checks (beta, Claude Enterprise only).

| `type` | Cause | `reason` values |
| --- | --- | --- |
| `unreadable` | The file can hold a label, but something in the file kept Anthropic from reading one. | `encrypted`, `legacy_binary`, `damaged`, `too_large`, `null` |
| `not_checked` | Anthropic didn't read the labels, or the read didn't finish. | `time_limit`, `failed`, `not_supported`, `null` |

A `null` reason can come with either type, so group on `type` first.